Roughly 1,000 extra prompt tokens weigh differently depending on how a workload is shaped. In an agent loop of many turns with prompt caching on, those tokens are billed at the cache-read price from the second request onward. A short task that is done in one request has no later turns to soften the cost, so it feels the addition most. The tokens are the definition of the Claude advisor tool (beta), and they are sent whether or not the executor model ever asks for advice.